Claude Code's auto-updater streams binary downloads to disk instead of buffering them in memory, a change made in version 2.1.205 that cut the updater's peak memory usage by roughly 400 MB. An earlier release, 2.1.203, reduced both binary size and startup memory by about 7 MB each, by loading a large bundled dependency lazily instead of inlining it.